Setting `ANTHROPIC_WORKSPACE_ID` does not add a header to Claude API requests from Anthropic's C# SDK if the client uses an API key. The `anthropic-workspace-id` header can be sent explicitly, either through `ClientOptions.ExtraHeaders` for every request from a client or through `WithOptions` for a copy of one.

```csharp
AnthropicClient client = new(new ClientOptions
{
    ExtraHeaders = new Dictionary<string, string> { ["anthropic-workspace-id"] = "wrkspc_..." },
});
```